**Q: Syntax for the legal plugin's e-signature command? Any caveats?**

In Anthropic's Legal Productivity Plugin, from the repository anthropics/knowledge-work-plugins, the usage is:

```
/signature-request $ARGUMENTS
```

The argument hint, which tells you what to supply after the command name, is "<document or contract to send>". So the argument identifies the agreement you want prepared for signature.

Two caveats are stated in the skill itself. It assists with legal workflows but does not provide legal advice. It also says to verify that documents are in final form before sending them for signature. The skill's wording is: "This command assists with legal workflows but does not provide legal advice. Verify documents are in final form before sending for signature."